Owen, an electrical contractor, sends over the foreman's weekly hours. One line belongs to a person who appears nowhere in the company's hiring paperwork, though the hours look ordinary.

The payroll-prep skill in Anthropic's Small Business plugin tells Claude not to include a timesheet name that has no hire record, even when the hours look normal. Such a name is either a new person nobody set up or an error, so Claude is told to ask the owner which it is. The skill's example:

```
"D. Amara" appears on the sheet with 22 hours. No hire record.
New apprentice, or a name I should be matching to someone?
```

The skill gives its reason directly: paying first and sorting it out later creates a tax and classification problem.